**Left-out response: the scope of the edit**

A left-out response is one that you omit from `messages`, for example an empty one. With async tools on the Claude Messages API, a call's new result then goes in the last `user` message. Change that call's block only. Other blocks stay, including a wait call's answer, which says how that wait ended. If Claude's response to job 12's first running result was empty and the job then finishes, the message becomes:

```json
{
  "role": "user",
  "content": [
    { "type": "tool_result", "tool_use_id": "toolu_01", "content": "Job 12: 227 passed, 1 failed: test_login" }
  ]
}
```

Requests that send `thread` have further limits to check before changing an earlier message.